**Lab exercise: one memory, four API calls**

This exercise uses the Python SDK against a Claude Managed Agents memory store (beta), which holds information that agents keep between sessions. It assumes an SDK `client` and an existing `store`.

**Step 1. Add a memory.** Supply the store ID, a `path` and the `content`. The underlying request is `POST /v1/memory_stores/{memory_store_id}/memories`.

```python
mem = client.beta.memory_stores.memories.create(
    store.id,
    path="/preferences/formatting.md",
    content="Always use tabs, not spaces.",
)
```

Running this step again with new text is not a way to edit the memory. Create does not overwrite, and edits go through update.

**Step 2. Read it back.** Fetching a single memory by ID returns all of its content.

```python
retrieved = client.beta.memory_stores.memories.retrieve(
    mem.id,
    memory_store_id=store.id,
)
print(retrieved.content)
```

**Step 3. Rename it.** Update (`POST /v1/memory_stores/{memory_store_id}/memories/{memory_id}`) addresses the memory by ID. It accepts a new `content`, a new `path`, or the two together. A new `path` amounts to a rename.

```python
client.beta.memory_stores.memories.update(
    mem.id,
    memory_store_id=store.id,
    path="/archive/2026_q1_formatting.md",
)
```

**Step 4. Remove it.**

```python
client.beta.memory_stores.memories.delete(
    mem.id,
    memory_store_id=store.id,
)
```

The memory is now gone from the store, but its memory versions, the immutable records written by each change, are not deleted with it.

**Check your understanding.** Compare the arguments across the four calls. Create takes `store.id` first, because the memory has no ID yet. Retrieve, update and delete take `mem.id` first and receive the store through the `memory_store_id` keyword.